**Q: What does teleporting a Claude Code cloud session actually bring over? Only the chat, or the code branch as well?**

Teleporting pulls a cloud session into your terminal. Claude first verifies that you're in the correct repository, then loads the conversation. To get the session's branch too, meet the teleport requirements and run:

```bash
claude --teleport
```

The requirements are:

* A clean git state: commit your changes first, or stash them when Teleport prompts you.
* A checkout of the same repository as the session, not a fork.
* The cloud session's branch has been pushed to the remote.
* You're authenticated to the same claude.ai account used in the cloud session.